**The Anthropic Python SDK's rule for `max_tokens` above about 21k**

The Anthropic Python SDK ties large output limits to streaming. `max_tokens`, the parameter that caps the length of a Claude Messages API response, can exceed approximately 21k only on a streamed request. A call that does not stream has to stay under that level, as this one does:

```python
response = client.beta.messages.create(
    model="claude-opus-5-6",
    messages=[{"role": "user", "content": prompt}],
    max_tokens=20000,
)
```

The threshold is approximate, and 20000 sits below it.